The owner of a catering company bids on Chilean public contracts and is wary of letting an assistant change things in her account. She wants to know what it can do by itself and what stays in her hands.

The Masnet plugin for Claude separates these cases, and all of it depends on her authorization. Once authorized, it can leave notes, reminders and marks, and those can be undone for 24 hours. It can also prepare emails, decisions, bid lines and quotes, but she confirms those herself in Masnet. So a reminder about a tender can be set and reversed within a day, while a quote or a bid line waits in Masnet until she approves it.